The Claude API, claude.ai and Claude Code each hold their own custom Agent Skills. Nothing syncs between these three surfaces. A Skill uploaded through the API is unavailable on claude.ai and in Claude Code, and the reverse is also true: one added on claude.ai or in Claude Code is unavailable through the API. Every surface therefore requires its own upload and its own ongoing management.